**I have four custom tools. How do I pick which ones should report back later?**

*They are a config read, a search, a release build and a job on our render farm.*

Sort them by how long they take. Async tools on the Claude Messages API are meant for custom tools that run for minutes, such as a build, a test run or a job on another system. Your release build and render job fit: answer those calls with a `tool_result` block that has `status: "running"` and send the outcome later. If the config read and the search come back in seconds, give them ordinary results. That path is simpler, because sending a result later usually costs another request and another response.